An online auction house notices a hole in its event log. For a stretch on Sunday, its server received no organization-level notifications from Claude Platform, and that stretch matches the period when the company's encryption key had been made unavailable by mistake.

The two are connected. Organization webhooks (beta) remain available on the Claude API when an organization uses customer-managed encryption keys (CMEK), but some endpoints depend on the key of the Default Workspace. While Anthropic can't use that key, those endpoints lose their events.

The fix is to make the Default Workspace's key usable by Anthropic again, since the loss continues for as long as it isn't. The developer should treat Sunday's missing events as lost and allow for the same gap whenever that key is out of reach.